At a regional newspaper, Aiko is comparing a staff directory against Claude's team lists name by name, looking for anyone who was left off before the new permissions take effect.

Claude Enterprise has two quicker ways to run this check before members are migrated to custom roles. Both start in Organization settings > Members. Aiko can use the Role and Group filters to identify members who aren't assigned to any group. Alternatively, she can click "Export CSV" to download the full member list, which includes role and group columns, and review it in a spreadsheet.

She then adds every unassigned member to the appropriate groups before continuing. Each member she plans to migrate needs to be in at least one group assigned to a custom role, because members migrated without group or role coverage lose access to all governed features.